**Giving a system prompt somewhere to keep its cache setting**

A bare string has no keys, so a Claude API system prompt written as one can't carry its own prompt caching marker. That is fine under automatic caching, because the marker goes on the request as a whole. Manual caching attaches the marker to a block, so the prompt becomes a text block with `type`, `text` and `cache_control`, wrapped in a list. Both forms, string and list of text blocks, are valid values of the `system` parameter.

```python
client.messages.create(
    model="claude-opus-5-6",
    max_tokens=16000,
    system=[{"type": "text", "text": "You are an expert on this large document...",
             "cache_control": {"type": "ephemeral"}}],
    messages=[{"role": "user", "content": "Summarize the key points"}]
)
```